**I'm new to this. Can I pull artifact analytics with whatever API key I already have?**

Only if that key has the right scope. Get Artifact Activity, the Claude API's beta analytics endpoint at `GET /v1/organizations/analytics/artifacts`, requires an API key that carries the `read:analytics` scope. Check your existing key for that scope before you write the integration, and use a key that has it for these calls. The key goes in the `Authorization` header as a bearer token:

```bash
curl -G https://api.anthropic.com/v1/organizations/analytics/artifacts \
    -H "Authorization: Bearer $ANTHROPIC_API_KEY" \
    -d 'date=2026-09-01'
```

In that command, `$ANTHROPIC_API_KEY` has to hold the key scoped with `read:analytics`.